**Worked example: a Create a version upload whose response was lost**

A release job uses Claude Platform's Plugins API to upload each build as a new version of an existing plugin. All runs of the job share one API key, and each build sets its own `release_notes`. Today's value is `build 412`.

Before uploading, the job reads the plugin and records its `latest_version_id`. It sends Create a version, and the connection drops before a response arrives. The upload might have been stored.

The job lists the plugin's versions and keeps those newer than the recorded one. A job that had recorded nothing would instead look at the versions created since its first attempt. Suppose two newer versions appear, and both have a `created_by` with the shared key's `api_key_id`. Since the key cannot separate the runs, the job compares `release_notes`:

| Newer version | `release_notes` | Verdict |
| --- | --- | --- |
| First | `null` | Cannot tell, so treat it as not yours |
| Second | `build 412` | Yours |

The second version matches, so the job goes on with it and uploads nothing more.

Had neither version matched, the job would send the upload again. That resend carries a known cost: if the first attempt is stored after all, the plugin ends up with two identical versions, and a single version cannot be deleted.

Finding the version shows that it was stored. If members cannot use the plugin's skills afterward, the team follows the troubleshooting procedure for an upload that returns `registration_pending`.